**Q: Code review flagged my tool result payload. What's wrong with it?**

In our Claude Managed Agents client (TypeScript SDK), I build a `user.custom_tool_result` with `custom_tool_use_id` set to the tool's name and `content` set to a plain string. A reviewer says both fields need changing.

**A:** The reviewer is right on both. `custom_tool_use_id` identifies the specific call you are answering, so it takes the `id` of the `agent.custom_tool_use` event, an event ID that looks like `sevt_abc123`. `content` is an array of content blocks, so wrap the string in a text block. With `event` as the incoming call and `output` as your string, the payload is:

```typescript
await client.beta.sessions.events.send(session.id, {
  events: [
    {
      type: "user.custom_tool_result",
      custom_tool_use_id: event.id,
      content: [{ type: "text", text: output }],
    },
  ],
});
```